A hiring manager for a restaurant group has an interview in an hour. He wants to pull up the candidate and her application, check the role she applied for, and leave a comment about her afterward. The company's recruiting records are in Gem, and he wonders whether he can reach them from Claude.

The Gem plugin in the Claude marketplace connects the two through the Gem MCP, a set of tools that brings Gem data into Claude. Six of its listed tools concern recruiting records: `get_application`, `get_job`, `get_opening`, `get_person`, `get_tasks` and `add_note_to_person`. Five of the six are named for fetching a kind of record, namely an application, a job, an opening, a person or tasks. The sixth, `add_note_to_person`, is named for his follow-up comment.

Gem's listing says applications can be pulled in natural language once the plugin is added with "Add to Claude."